A backend engineer named Tobias is adding an allowlist to his company's outbound proxy. A colleague's service needs to ask Anthropic for links that send customers off to be verified, and Tobias has to know the exact HTTP method and route to permit.

The call in question is Create Action URL, part of the Claude API's beta user profiles API. It produces a link that takes a user profile's end customer to the Verification Portal. The method is POST, and the route is nested under the profile it concerns:

```
POST /v1/user_profiles/{user_profile_id}/action_urls
```

On the direct Claude API the full address is `https://api.anthropic.com/v1/user_profiles/$USER_PROFILE_ID/action_urls`. Tobias's rule therefore has to allow POST requests, treat the segment after `user_profiles/` as a variable that holds the profile ID, and match the final segment `action_urls`, which is plural and written with an underscore.